**Briefing: "The Capability Curve" at Code with Claude**

"The Capability Curve" was a session listed for Code with Claude, an event run by Anthropic. Its page on claude.com, at the address claude.com/code-with-claude/session/tyo-the-capability-curve, described it in two short lines:

"Frontier models are getting more capable, fast. Where the curve is going, and what it means for developers building on Claude."

**The premise.** The description opened with a claim about pace. Frontier models, meaning the most advanced AI models, were said to be gaining capability quickly. This was the listing's own framing of the session, and the description attached no figure, benchmark or model version to it.

**The first topic.** According to the listing, the session would cover where the curve is going. The curve is the capability curve of the title, the trend in what frontier models can do over time.

**The second topic.** The listing also said that the session would address what that trend means for developers building on Claude, Anthropic's AI model. The premise concerned frontier models in general, while this practical question was tied specifically to people who build on Claude.